**Writing an organization spend limit from Rust**

Anyone looking for a `create` or `update` method on organization spend limits in anthropic-sdk-rust, Anthropic's Rust SDK, will not find one. The write request, `POST /v1/organizations/spend_limits`, belongs to a method named `set` on the beta resource `client.beta().organization().spend_limits()`. It accepts `SpendLimitSetParams` and gives back `BetaSpendLimit`. The other three methods on that resource are `retrieve`, `list` and `delete`.

```rust
// set_params is a SpendLimitSetParams
// POST /v1/organizations/spend_limits
let written = client.beta().organization().spend_limits().set(set_params).await;
```